**A project's settings no longer enable the Chrome integration**

If a project once switched on Claude Code's Chrome integration through its settings files and that stopped working, the cause is a change from October 5, 2026. Starting with version 2.1.290, project-level settings files were barred from enabling it. Passing `--chrome`, running `/chrome`, or configuring it in user settings became the ways to turn on Claude in Chrome.